A freelancer builds review-reply tools for restaurants and has just taken on a second client with its own AWS account. He assumes the token-issuer address from the first job is a general AWS address that he can paste again.

It is not reusable across accounts. For Workload Identity Federation, where an AWS workload exchanges an STS-issued token for Claude API access, Anthropic needs a federation issuer registered with the STS issuer URL of the account that the workload runs in. Every AWS account has its own, in this form:

```
https://<uuid>.tokens.sts.global.api.aws
```

To find the second client's URL, he first enables outbound web identity federation in that account, since it is off by default. The **IAM > Account settings** page of the AWS console then shows a **Get Token Issuer URL** field. He copies that value into the issuer's `issuer_url`.